**Q: I'm reading through the shopping side of commerce-agents and there are several packages with similar names. Which one holds what?**

The shopping agent in anthropics/commerce-agents is split into three pip packages and one directory. `shopping-agent-core`, imported as `shopping_agent`, has the shopping types, `StorefrontBackend`, the prompt, tool contracts, gates and executor. `shopping-agent-runtime`, imported as `shopping_agent_runtime`, has `ShoppingAgent`, the turn loop on the Messages API. `shopping-agent-sdk`, imported as `shopping_agent_sdk`, is the shopping agent on the Agent SDK and comes with a console. Finally, `shopping-agent/managed-agents/` is not a pip package; it holds the manifest and the storefront MCP server for Managed Agents. A Messages API host imports from the first two:

```python
from shopping_agent import ShoppingAgentConfig
from shopping_agent_runtime import ShoppingAgent
```